**Dictating the memo structure**

Dictating the structure is one of the techniques in the Claude Cowork prompt for a legal research memo. The prompt spells out the parts: question presented, short answer, discussion and open issues. This is the format that the memo's readers expect, so the draft Claude returns can be edited and does not need to be rewritten.